**Sandbox-served MCP servers and custom tools: no local block on read-only memories**

MCP servers and custom tools that you serve from a self-hosted sandbox are in the same position as `bash` when they touch a read-only memory store in Claude Managed Agents (beta). If the store was attached with `access: "read_only"`, nothing stops these three from modifying files in its directory on disk, unlike the `write` and `edit` tools, which refuse. The modification stays local. The worker that syncs the directory never uploads from a read-only store, so the store's contents are unaffected.